`group_by[]=actor`, combined with `products[]=claude_code`, makes the cost endpoint of the Usage and Cost Analytics API return Claude Code costs broken down per user. That API is in beta on Claude Platform. The query parameters are:

```text
products[]=claude_code&group_by[]=actor
```

Grouping by `api_key_id` in place of `actor` yields cost by API key. A separate option, the Claude Code Analytics API, supplies per-user estimated costs along with productivity metrics.